**Q: So I merged A1:G1 for a statement title in Office JS, then set `.values` on the merged range, and got `InvalidArgument`. What went wrong?**

The 3-statement-model skill in Anthropic's anthropics/financial-services repository lists this as a pitfall. According to the skill, calling `.merge()` and then setting `.values` on the merged range throws `InvalidArgument` because the range still reports its pre-merge dimensions.

Its fix reverses the order. Write the value to the top-left cell alone, and then merge and format the full range:

```js
ws.getRange("A1").values = [["INCOME STATEMENT"]];
const h = ws.getRange("A1:G1");
h.merge();
h.format.fill.color = "#1F4E79";
```

The fill `#1F4E79` is the dark blue that the skill uses by default for section headers.